Two requests land on a financial planning analyst's desk in the same afternoon. The finance director wants a forecast for one economic measure, and the sales director wants to see how several regions compare. Both requests call for numbers. In the Oxford Economics MCP connector, a Claude marketplace plugin that connects Claude to Oxford Economics' material, the tool for numbers is EconomicData. It returns numerical economic data and forecasts in two forms: for single indicators, or for cross-region comparisons. The finance director's request is the single-indicator case, and the sales director's is the cross-region case, so one tool covers both. If either director later asks for the reasoning in words, that belongs to the connector's other tool, EconomicAnalysis, which provides narrative answers grounded in Oxford Economics reports and research.